Midway through enrollment, a principal investigator learns that the study plan is being changed to describe a newly identified side effect. Forty people have already signed up. Do they need to agree again?

Yes, under the clinical-trial-protocol skill in Anthropic's anthropics/life-sciences repository. Its informed consent guidance, protocol Section 10.1, says re-consent is required if a protocol is amended with new risks. The stated condition is an amendment that brings new risks, which is his case.

The procedure has two parts. The amended informed consent form (ICF) is submitted to the IRB, the study's review board. Both currently enrolled participants and new participants sign the updated form. For him that means going back to those already enrolled for fresh signatures and using the updated version for everyone who joins afterward.